**Sometimes my memory store calls return the text and sometimes they don't. What decides that?**

The `view` query parameter does. On the Claude API's beta memory store endpoints, `view` sets whether a `memory` or `memory_version` in the response includes its `content`, and the default depends on the operation. Retrieve operations default to `full`. List, create and update operations default to `basic`, where a memory's `content` is `null`.

To get the text back from an update, ask for it:

```
POST /v1/memory_stores/{memory_store_id}/memories/{memory_id}?view=full
```

One limit comes with `full` on list operations: they return at most 20 items per page.